With service approaching, a junior associate wants to tidy up a reviewed privilege log by removing the bracketed labels after each citation. He also has time to check only some authorities tonight and wonders where to start.

The labels come from the privilege-log-review skill in the litigation-legal plugin of Anthropic's claude-for-legal repository, which has Claude tag each authority by origin. According to the skill, citations tagged `verify`, meaning `[web search — verify]` and `[model knowledge — verify]`, carry higher fabrication risk and should be checked first. That gives the associate his order of work.

As for the cleanup, the skill tells Claude never to strip or collapse the tags. It describes them as the reviewing attorney's signal about which authorities to re-confirm before service. Removing them would take that signal away from the attorney who reviews the log.